Teams are writing code at an ever faster pace because of coding agents, Anthropic observed in October 2026, yet reviewing that code remains a bottleneck that "hasn't eased." The company described changes to its review tool in speed, in how well it finds the bugs that matter, and in how easily it can be tuned repository by repository. Those were the areas Anthropic said it improved when it brought Claude Code's Code Review to general availability.